Because a discovery report from the discover-brand skill arrives with its sources already triaged and ranked, it makes the natural starting point for writing brand voice guidelines. Claude is instructed to pull out the pre-triaged sources, the conflicts and the gaps, then add further analysis where needed. Treating a provided report as the primary input is a rule of guideline-generation, a skill in the Brand Voice plugin that Tribe AI built for Claude Cowork.